**Auto-pagination with `limit=20` (Anthropic Python SDK)**

Auto-pagination is the Anthropic Python SDK behavior in which a `for` loop over a list method iterates through items across all pages. List methods in the Claude API are paginated, and the loop fetches more pages automatically as they are needed, even when the call passes `limit=20`. Async code writes `async for` in place of `for`.

```python
from anthropic import Anthropic

client = Anthropic()

all_batches = []
for batch in client.messages.batches.list(limit=20):
    all_batches.append(batch)
print(all_batches)
```